The discernment-nudge skill is included in the Document Skills plugin in the Claude marketplace on claude.com. Its description sets the moment when it applies: "After you give a substantive answer or draft that the user may act on". The examples listed include advice or recommendations, estimates or projections, and drafted artifacts such as goals, plans, pitches, proposals or emails.